A regional director oversees two factories and offers to describe the schedule once for both. Part 2 of the time interview in the Claude for Manufacturing plugin's `onboarding` skill asks its four questions per site, and one site's answers are not silently carried to another; `config-profile.md` explains the inheritance rule. The first question is the shift pattern, which could be two 8s, three 8s, two 12s, 4-on-4-off or something else, with the actual clock start times and not just the count. The second is when the production day starts. The third is which day a shift that crosses midnight belongs to. The fourth is what counts as planned production time. The director answers all four for each factory.